**After I filled in `tools` on my `mcp_toolset`, the listing block vanished from responses. Bug? And will new server tools get merged in?**

Neither. In Claude's MCP connector, a `tools` array on an `mcp_toolset` pins that server's tool list, a beta capability that needs `mcp-client-2026-09-15` or `mcp-client-2026-11-21`. An `mcp_tool_listing` block appears only when the API asks a server for its tools. With a pinned toolset the API does not ask, so no block is produced for that server. Nothing gets merged either: the toolset is exactly the entries you supplied, so a tool that the server adds later is not part of it. Your settings keep working, because `default_config` (set-wide defaults) and `configs` (per-tool overrides such as `"enabled": false`) are applied to the pinned entries.